**Privacy Masking example (Zoom plugin, cobrowse-sdk skill)**

The Privacy Masking example is a short file in the cobrowse-sdk skill of the partner-built Zoom plugin, a Claude plugin for planning, building, and debugging Zoom integrations. It lives in Anthropic's knowledge-work-plugins GitHub repository at `partner-built/zoom-plugin/skills/cobrowse-sdk/examples/privacy-masking.md`. Its instruction is one sentence: "Configure masking selectors for sensitive customer fields so agents cannot view protected values." The file contains no code of its own and refers readers to two other pages, titled Features (official) and Get Started.